**Sending a user to Zoom to authorize an app**

Sending a user to Zoom for authorization takes a redirect to `https://zoom.us/oauth/authorize` with four query parameters attached. Two are read from environment variables (`ZOOM_CLIENT_ID` supplies `client_id` and `ZOOM_REDIRECT_URL` supplies `redirect_uri`), `response_type` is set to `code`, and `state` carries the app's random value for Cross-Site Request Forgery (CSRF) protection.

```javascript
const authURL = new URL('https://zoom.us/oauth/authorize');
authURL.searchParams.set('response_type', 'code');
authURL.searchParams.set('client_id', process.env.ZOOM_CLIENT_ID);
authURL.searchParams.set('redirect_uri', process.env.ZOOM_REDIRECT_URL);
authURL.searchParams.set('state', state);
res.redirect(authURL.toString());
```

This is how the `/auth` route ends in the OAuth state example of the Zoom plugin, a partner-built plugin for Claude.